**Tightening a one-sentence summary of Access Transparency**

An internal wiki describes the feature like this: "Access Transparency is a Claude feature that logs whenever Anthropic looks at our API data." Three phrases in that sentence need repair.

*"A Claude feature"* suggests that anyone can have it. Availability is limited to eligible customers, and eligibility is found in the contract terms or by asking the Anthropic account representative. The sentence also omits where the record goes: audit events are delivered through the Compliance API.

*"Whenever Anthropic looks"* makes access sound open-ended. Anthropic personnel access customer content only for safety review or incident response, and always under a reason code from a published set. Access Transparency is designed to let the customer see that access.

*"Our API data"* is too wide. The covered APIs and features are the ones that zero data retention (ZDR) covers, which leaves out the Files API, the Message Batches API and Anthropic-hosted stateful applications, among others. On Claude Platform (the Claude API), data held in customer-owned storage has no record either. A workspace where the feature isn't on produces no records when it is on for only some workspaces.

A corrected entry could read: "Access Transparency, available to eligible customers, reports through the Compliance API each human view by Anthropic personnel of our covered prompts and responses. Such access happens only for safety review or incident response under a published reason code. Features outside ZDR, data in customer-owned storage and workspaces without the feature have no record."